`CLAUDE_CODE_DISABLE_NONESSENTIAL_TRAFFIC` is the variable for an organization-wide telemetry opt-out in Claude Code. Setting it to `1` inside the `env` key of managed settings turns off Anthropic-bound usage metrics, error reports, and surveys on every device. Managed settings are the policy that administrators deliver from the Claude admin console, an MDM system, or a file on disk. Per-category variables also exist.